**Linking Claude to Customer.io**

Someone who wants Claude connected to Customer.io can use the official MCP connector for Customer.io. In the Claude marketplace, the plugin that sets up the link through this connector is named Customer.io, after the product itself. The address of its listing is claude.com/marketplace/plugins/customer-io, among the marketplace's plugin pages.